The model-update skill in Anthropic's anthropics/financial-services repository lists three deliverables in its final step, Output. The first is an updated Excel model, which depends on the user providing the existing model. The second is an estimate change summary, written in markdown or Word. The third is an updated derivation of the price target.